A tool that compares hosting costs for a customer-feedback product adds 1.1x to Anthropic's token rates whenever a user ticks "keep it in the US," whichever cloud is selected. The developer wants to know where that shortcut is valid.

The 1.1x figure is Anthropic's data residency multiplier for US-only inference on Claude 4.6 and later models. It applies on the first-party Claude API, Claude Platform on AWS and Claude Models on Google Cloud (Anthropic managed). In Claude in Microsoft Foundry, it applies to deployments that use the US Data Zone Standard deployment type.

Amazon Bedrock and Claude Models on Google Cloud (Google managed) are partner-operated, and they have independent regional pricing. For those two options, the tool should read rates from the Amazon Bedrock and Google Cloud price lists. Claude Platform on AWS and Amazon Bedrock therefore need separate entries, even though both involve AWS.